**Q: I'm wary of letting an AI decide how an unusual deal gets recognized. And how would Claude even know what's "unusual" for us?**

In contract to ledger extraction with Claude Cowork, you keep that judgment by asking Claude to flag exceptions: contracts that don't match a standard pattern get held for your review before booking. Standard deals flow through to the revenue recognition intake sheet, and the odd ones stop at your desk. As for the definition, you supply it. "Standard pattern" means whatever the ASC 606 policy memo in your working folder says it means, so put your definitions in that memo and keep it alongside the contracts.